**What `components` leaves out**

`components` is a list that the Claude Enterprise Plugins API reports for a plugin version, and it is not a full account of what the version declares. Monitors, LSP (Language Server Protocol) servers, workflows, and app settings do not appear in it. The `reach` field, which summarizes how far a version extends on members' machines and beyond, does count them along with every other declaration. As a result, an empty `components` list can sit beside `reach: privileged`, or beside `reach: remote` when another declaration makes the version `remote`.